**Q: I want Claude Code to run my lint script every time it changes a file, but not after every shell command or file read. How do I set that up?**

Define a hook on the `PostToolUse` event, which fires after a tool call, and give it a matcher for the two tools that write and edit files. Hooks go in a JSON settings file such as `.claude/settings.json`:

```json
{
  "hooks": {
    "PostToolUse": [
      {
        "matcher": "Edit|Write",
        "hooks": [
          {
            "type": "command",
            "command": "/path/to/lint-check.sh"
          }
        ]
      }
    ]
  }
}
```

The matcher `Edit|Write` is a list of exact tool names, so the script runs only when Claude uses the Edit tool or the Write tool. The inner object is the handler, here a shell command. Replace `/path/to/lint-check.sh` with the path of your own script.